**The host key trust prompt in Claude Desktop**

Claude Desktop's host key prompt shows the fingerprint of a key that isn't on record and asks the user whether to trust it. It appears when the device's OpenSSH client makes the connection and the app is able to show a prompt. No question is asked if the user's own SSH configuration accepts new keys without asking. Once the user trusts a key, the app records it in the user's `known_hosts` file.